**Questions students ask about the claude-for-legal study-plan skill**

These answers concern `/law-student:study-plan`, a skill in the Law Student plugin of Anthropic's claude-for-legal repository.

*I'm keeping my commercial prep course. Will this plan double my workload?*
In supplement mode it is designed not to. The course stays your primary curriculum, and its calendar is left alone. The skill's lighter daily schedule layers on extra MBE drilling for weak subjects, targeted essay practice and flashcard loops on missed topics. An entry in `confidence_flags` notes the assumption that you are on track with the course and asks you to report falling behind so the plan can be redone.

*What will my days contain in a normal-mode plan, with the exam four or more weeks off?*
That depends on the phase. During learning you cover one subject per ~3-5 days through outlining, reading, flashcards and a few MBE or essay questions on fresh material. Drilling rotates all subjects with more MBE volume, more essays and simulated conditions. Review targets the weakest subtopics in `session_history`, the log of your completed sessions, along with full practice exams and light review of strong areas.

*Why are only two weeks scheduled day by day?*
Later time is allocated by week and filled in as you finish sessions, so the plan follows your actual progress.

*Do I get a say before it is saved?*
Yes. The skill tells Claude to give a prose summary instead of raw YAML, ask whether the plan is too ambitious, too light or missing a subject, adjust, and then write the file.

*What is the line at the top of the summary?*
It is `STUDY NOTES — NOT LEGAL ADVICE`, required verbatim from the plugin config's `## Outputs` section as the first line of in-chat summaries and companion files like `study-plan.md`. It cannot be dropped, reworded or relocated. The YAML data file does not carry it.